A conversation may need more token spending at one point and less at another, and a developer usually wants the prompt cache to survive the switch. On supported platforms, Claude Opus 5.6, Claude Mythos 5.2 and Claude Fable 5.2 allow that: the effort level can change mid-conversation with the cache kept. The mechanism is a per-message `output_config`, known as per-message effort.